Monday mornings at a recipe-translation service start with a chat bot posting how much Claude the company consumed and what it spent. The developer building the bot wants a role that reads those two figures and nothing more. On Claude Platform on AWS, the Usage and Cost Analytics API provides them through two routes, each with its own IAM action:

```text
GET /v1/organizations/analytics/usage   ListAccountUsage
GET /v1/organizations/analytics/cost    ListAccountCost
```

A custom policy listing `aws-external-anthropic:ListAccountUsage` and `aws-external-anthropic:ListAccountCost` authorizes both calls. A bot that only reports spending needs just the second action. One detail matters for log searches: CloudTrail records both routes as Data events. That differs from the workspace, external key and telemetry destination routes under `/v1/organizations`, which are Management events.